A field survey project has ended, and Mateo is returning its Ubuntu 24.04 laptops to the connected office pool. He is tired of delivering Claude Desktop versions by hand and wants the regular build back.

The laptops have the offline package of Claude Desktop on third-party (3P) for Linux, and the standard package installs over it:

1. If a device gets the offline package from the organization's own apt repository, remove that apt source.
2. Add Anthropic's apt repository, so that `apt` checks the package's signature.
3. Install the standard package, and confirm if `apt` lists the change as a downgrade.

```bash
sudo apt update && sudo apt install claude-desktop/stable
```

The app then downloads its components from `downloads.claude.ai` again. On Ubuntu 24.04 or later, tasks in the standard package need `virtiofsd` from the `universe` component of the package mirror, so Mateo checks that his mirror carries it.